The Deal Desk UI is the chat-first front end of an Anthropic workshop app built on the Claude Managed Agents API. It streams every event from the session. From the same interface, the user can confirm gated tool calls, define outcomes inline, and tab into the thread of each sub-agent on the app's M&A research team.